**Listing projects for analytics from Python (beta)**

Analytics for the new projects experience include a list of projects, offered in beta. Python developers gained access to it on 2026-12-03, when version 2.17.0 of the Anthropic Python SDK was released. That version carried one further API addition, an error code whose name refers to URL fetching being disabled for an organization: `organization_url_fetch_disabled`.